Pendo spins up a Claude Managed Agents session on the cloud every time it starts a customer workflow, according to Chief AI Officer Zain Lakhani. The product analytics company no longer routes through its own infrastructure for the intelligence and goes directly to Claude. Lakhani said the session is given a copy of the customer's question, the intelligence insights, and what Pendo learned from past sessions. Those inputs are paired with Pendo data, and the session returns results.